**How to use Claude Academy and tell Anthropic what worked**

Claude Academy is Anthropic's set of educational materials on using AI safely and effectively. These steps follow Anthropic's description in its August 20, 2026 post, "Anthropic's approach to teaching and learning AI."

1. **Open it.** Go to academy.claude.com, or use the "Learn more" tab in your Claude profile menu.
2. **Choose material.** Claude Academy recommends courses based on your areas of interest and completed learning. If you want Claude to recommend courses or learning paths based on how you work, install the Claude Academy Skill.
3. **Practice as you go.** The use cases, tutorials and courses encourage you to practice with Claude, and the exercises encourage reflection and experimentation so you can discover what works best for you.
4. **Send feedback.** Each course, each tutorial and each use case gives you a chance to share what worked for you and how Anthropic can improve. Anthropic says it welcomes feedback about what kind of learning suits you best.

The feedback step connects to what Anthropic said about where Claude Academy is heading. In the August 20, 2026 post, the company stated that it was excited to shape the future of Claude Academy in partnership with its users. It also said it anticipated change in the learning itself: "As Claude becomes more capable, we anticipate new opportunities for personalized and interactive learning will emerge." That statement is Anthropic's forecast, conditioned on Claude's growing capability.